**Worked example: reading webhook follow-ups while offboarding EFS customers**

Consider a company approved to offer Enterprise Frontier Safeguards (EFS) to its customers on Claude Platform. It has subscribed an organization webhook endpoint to **Program status updated** in the Claude Console; with the API, the equivalent is listing `user_profile.program_status_updated` in `enabled_events`. Organization webhooks exist only on Claude Platform, and an organization approved to offer EFS usually doesn't have to request access to them.

Whenever an event arrives, the handler retrieves the user profile named by `data.user_profile_id` and acts on that profile's `programs.efs`, which can be newer than the event itself. Suppose three such lookups produce three different results.

- **Customer A:** `programs.efs.status` reads `rejected`. This customer is served with EFS rather than zero data retention, so the company moves the customer's traffic off EFS.
- **Customer B:** `programs.efs` is `null`. The company's records show that it removed this customer's eligibility mark, so the empty value is the expected outcome.
- **Customer C:** the retrieval returns a 404 error, which means the user profile was deleted.

These results line up with the kinds of action a platform takes when it ends EFS for a customer: shifting traffic away, taking off the eligibility mark, or deleting the user profile. For A the lookup calls for one of those actions, while for B and C it reflects one that has already happened. Since the event doesn't cover every change, the company also retrieves all its customers' profiles on a schedule.